**Q: I share checking and savings from one bank login with Claude's Personal Finance. Can "Unlink" drop just the savings account, and does it wipe what Claude told me?**

No on both counts. In Personal Finance, which is in beta on Pro, Max, and Ultra plans in the US, unlinking works per bank login: every account linked with that login is unlinked, and a single account can't be unlinked. Claude then stops reading your accounts at that bank. What Claude already said stays in your chats, and in any artifacts or shared links, until you remove them. You can link the bank again later. Be careful if it's your last linked bank, because unlinking it permanently deletes your widgets, their settings, and your setup answers.